An old ingestion appliance at a radio station can't unpack compressed request bodies, yet it has to take in traces from the station's Claude-powered playlist-notes generator. The engineer also wants to spot those requests in the access log.

The Claude API sends OpenTelemetry spans to the OTLP endpoint configured as a destination. Its requests normally carry these headers, with a gzip-compressed body:

```
User-Agent: Claude-Platform
Content-Encoding: gzip
```

The user agent appears on every request, which solves the log search. For compression there is a fallback. If the endpoint answers a compressed request with `400`, `406`, `415` or `422`, the API sends the same spans again right away without compression. It then usually leaves compression off for that destination for about a day, so the appliance should expect gzip to return and reject it the same way. The resend counts toward the delivery's 10-second total timeout.